**Q: Ran my cURL request with a schema and went hunting for a `parsed` or `json` field in Claude's response. Am I missing it?**

Look in the text content block instead. When you use Claude structured outputs (a JSON schema sent in `output_config.format`) from cURL or `ant messages create`, the JSON matching your schema is returned in the response's text content block.

Suppose the schema requires `name`, `email`, `plan_interest` and `demo_requested`, and you ask `claude-opus-5-6` to extract details from an email in which John Smith wants an Enterprise demo. The text block then holds JSON like this:

```json
{
  "name": "John Smith",
  "email": "john@example.com",
  "plan_interest": "Enterprise",
  "demo_requested": true
}
```

Read that text and parse it as JSON in your script.